**Following one trusted meeting guest through the compliance feed**

Members of an organization can keep a list of trusted guests for meetings, made up of external guests, and changes to that list are logged in the compliance activities that the Claude API returns from `GET /v1/compliance/activities`. Because a guest has one tagged ID across all of that organization's records, such as "mttg_01HX...", grouping on `trusted_guest_id` collects the additions and removals for the same person. An addition appears as `meeting_trusted_guest_added` (object `MeetingTrustedGuestAdded`), and a removal appears as `meeting_trusted_guest_removed` (object `MeetingTrustedGuestRemoved`).